**Measuring what the cache saves**

Input tokens in a Claude Agent SDK run are charged at three rates. Ordinary input has the standard rate, writing new prompt cache entries is charged above it, and reading existing entries is charged at a reduced rate. To see whether caching pays off, keep a separate tally for each kind instead of merging them. The usage object supplies the numbers: `input_tokens` for standard input, `cache_creation_input_tokens` for cache writes, and `cache_read_input_tokens` for cache reads.